Some decisions made during this Claude Console procedure are irreversible, so a team plans before it starts. The procedure begins with getting access, continues with adding storage buckets and encryption keys as cloud resources, and then turns the feature on for a workspace. Setting a policy for new workspaces is an optional fourth part, and a check of the setup comes last. These five parts set up Enterprise Frontier Safeguards (EFS), a beta feature, on Claude Platform.